For an internal wiki at an architecture firm, Daniel is drawing up a table with one row per Claude model and one column for each setting of how hard the model works on a request. He doesn't yet know how many columns he needs or what to call them.

The Anthropic Terraform provider's `anthropic_models` data source gives him the headings. Its `items.capabilities.effort` object reports effort (`reasoning_effort`) support and the available levels. Inside it are a read-only Boolean named `supported` and five nested attributes, one for each effort level:

```text
items.capabilities.effort.supported
items.capabilities.effort.low
items.capabilities.effort.medium
items.capabilities.effort.high
items.capabilities.effort.xhigh
items.capabilities.effort.max
```

Daniel's table therefore has five level columns: `low`, `medium`, `high`, `xhigh` and `max`. A sixth column, filled from `supported`, shows whether the model supports the effort capability. All of these attributes are read-only.